**Someone broke access to a KMS key that several of our EFS customers on Bedrock share. It's Friday evening. Can the fix wait until Monday?**

No. If a key or bucket used for Enterprise Frontier Safeguards (EFS) on Amazon Bedrock becomes unavailable, you have 24 hours to restore access. Past that window, the end customers who use that bucket and key can lose access to the models that EFS covers.

While you're writing the runbook, add the two other ongoing duties for a platform. Track each end customer's approval status with Anthropic. And when you onboard a new end customer, check them against the newest eligibility list, Anthropic's list of who qualifies, instead of a copy you downloaded earlier.